**Provisioning a fresh dev box for self-hosted Claude Managed Agents on Docker Compose. Hardware and software checklist, please.**

For hardware, either x86-64 or Arm works, and the host should have at least two CPUs. A smaller host is handled by setting `CMA_SANDBOX_CPUS` to its CPU count when you create the stack's `.env` file. On a one-CPU machine, that line is:

```text
CMA_SANDBOX_CPUS=1
```

For software, install the latest version of Docker Engine with the Compose plugin. The command you need is `docker compose`, with a space, and not the older `docker-compose`. The machine where you run Docker also needs `openssl`, which generates the stack's secrets, and the `ant` CLI, which you use to create an agent and chat with it from the terminal.